A consultant who builds desktop automations maintains a reference sheet of the Claude Platform features he uses, with a column for each data-handling status. The row for having Claude click and type in desktop applications is still empty.

That row is the computer use tool, which provides screenshots plus mouse and keyboard control. Its HIPAA readiness status is eligible. Its zero data retention status is also eligible, with restrictions applying to Covered Models.

Both entries have a defined scope, which the sheet should record: requests to `/v1/messages`, the Messages API endpoint, that include the `computer` toolset or tool. The toolset form is `computer_toolset_20260801`, and the earlier tool versions, in beta, are `computer_20251124` and `computer_20250124`. Claude Managed Agents needs no entry in this row, because the computer use tool is not available there.